**The deadline for rescuing scripts at the cap**

The next result on the thread is your deadline. In Claude Managed Agents with async tools, two groups of scripts are ended at the cap: those that call again after a first budget error, and those paused over the agent's large amount of unread output. Separately, a thread running only MCP Tasks has them canceled and their scripts ended. To preserve the two groups, act before any open call on their thread has a result, and hold back your own answer to a waiting call until you have raised or removed the `budget`.